A common habit in chat code is to pull out the assistant's words, show them, and append that same string to the history. With the Claude API's beta compaction feature enabled, that habit is a bug. The server's summary of earlier context comes back as its own `compaction` block, separate from the text, and a text-only history discards it although later requests must include it. Compaction runs on Fable / Mythos 5/5.1/5.2, Opus 4.6+ and Sonnet 4.6+. The TypeScript fix is to store `response.content`:

```typescript
// Wrong: drops the compaction block
// messages.push({ role: "assistant", content: textBlock?.text ?? "" });
messages.push({ role: "assistant", content: response.content });
```